Pasting only the anchor element is not enough to get the Claude button's look, because the fill, border, font and layout are defined elsewhere. The markup refers to them by class name:

```html
<a class="claude-button" href="/auth/claude">
```

The rules for `claude-button` come from Anthropic's button CSS. In the Claude Platform OAuth beta, the sign-in sample and the Linked billing sample each require it.